Guest restrictions under Claude Tag's guest policy aren't strictly tied to a guest being present. The policy, set through `guest_policy` in the Claude Tag API, usually takes effect while a Slack guest is in the channel. Two kinds of shared channel are exceptions: those shared through Slack Connect and those shared across an Enterprise Grid. In them, the restrictions can apply even when the channel has no guest at all. The API is in beta and limited to Claude Enterprise organizations.